`ZOOM_VIDEO_SDK_KEY` is a required environment variable for Android apps built on the Zoom Video SDK, as listed in the Android environment variables reference of the video-sdk skill. That skill belongs to the partner-built Zoom plugin in Anthropic's knowledge-work-plugins repository on GitHub. The variable is part of the Video SDK credential pair. Its value is found in Zoom Marketplace: open the Video SDK app and look under App Credentials.